Hundreds of science-based interventions for reading growth are available to an AI tutor that decides, in the moment, how to coach each student. Elementary students also take part in voice-based AI dialogues and comprehension conversations with this tutor. Anthropic's customer case study lists both capabilities among the things done with Claude's assistance by Amira, the reading technology developed by Amira Learning.